A developer making a virtual photo booth receives raw frames from a Zoom session, but his drawing code expects red, green and blue values and the frames don't arrive that way.

The Zoom Video SDK for Windows delivers raw video as YUV420. The `video-sdk/windows` skill in the partner-built Zoom plugin (anthropics/knowledge-work-plugins) converts it to RGB with ITU-R BT.601 integer math. For each pixel it subtracts 16 from Y and 128 from both U and V, applies fixed coefficients, shifts right by 8, and clamps each channel to [0, 255].

```cpp
int C = Y - 16;
int D = U - 128;
int E = V - 128;

int R = (298 * C + 409 * E + 128) >> 8;
int G = (298 * C - 100 * D - 208 * E + 128) >> 8;
int B = (298 * C + 516 * D + 128) >> 8;

R = (R < 0) ? 0 : (R > 255) ? 255 : R;
G = (G < 0) ? 0 : (G > 255) ? 255 : G;
B = (B < 0) ? 0 : (B > 255) ? 255 : B;
```

The skill cautions that YUV conversion is CPU intensive and can cause frame drops.